**Q: How fast does my endpoint need to respond to Claude API span deliveries?**

Three time limits apply to the endpoint that receives the Claude API's OpenTelemetry spans. On every request, it has 5 seconds to finish the TLS handshake and 5 seconds to send the response headers. The delivery as a whole times out at 10 seconds.

That 10-second total covers any resend too, such as the uncompressed resend that follows when your endpoint rejects a gzip request with `400`, `406`, `415` or `422`. An endpoint that misses a limit produces a Timeout error, which you can see by hovering over **Failing** in the **Delivery** column of the Claude Console's OpenTelemetry settings page.